**A notice that a safety check is going away**

Chen, a platform engineer, uses Claude Code in auto mode through her company's gateway, with a hook that rewrites tool input before a tool runs. After an update she saw warnings about something ending and wondered whether her setup had broken.

Both warnings were added in Claude Code 2.1.339 (December 7, 2026). The first says that auto mode's built-in safety check is ending. It appears in sessions that connect to Anthropic directly or through a gateway and don't get the server-side check that replaces it, so seeing it tells Chen that her session lacks the replacement.

The second warning describes what will change for hooks that edit tool input after the built-in check ends, for sessions that connect directly or through a gateway. Chen reads it against her hook to learn what will change.